**Continuing a response that hit a limit (Rust SDK)**

A response that stopped at a limit can be continued from Rust code. Since version 0.5.0 (2026-12-22), the Anthropic SDK for Rust has supported this in two steps: send the beta value `resumption-2026-10-08`, then enable `resumption`. To control the amount of time the server spends working on a request, the same release added a server timeout, which is set through `server_timeout_minutes`.